# Pre-Merge Checklist for New `ant apply` Resource Files

This list covers commits that add Claude Managed Agents resources to a repository synced by `ant apply`, the Anthropic CLI command (`ant` 2.18.0 or later) that creates or updates resources from files.

**☐ The environment file is a create body.** A YAML file under `environments/` carries the same fields as the request that creates an environment. For a cloud environment with limited networking that still permits package managers, `environments/cloud.yaml` reads:

```yaml
name: summarizer-env
config: {type: cloud, networking: {type: limited, allow_package_managers: true}}
```

**☐ Vault files hold no credential.** Open each file under `vaults/`. A file such as `vaults/team.yaml` may contain `display_name` and metadata only, because it defines the container. Reject the change if a token, key or password appears in it.

**☐ Each skill has its own directory.** Confirm that `SKILL.md` is at the top of that directory, for example `skills/pr-summary/SKILL.md`.

**☐ Each memory store is one file.** Unlike a skill, a memory store needs no folder of its own; `memory_stores/notes.yaml` is the complete definition of one store.

**☐ The plan has been read.** Preview the sync on the files that the commit touches. `--dry-run` leaves the Claude API resources unchanged, and with `-v` the printed plan shows every field:

```sh
ant apply --dry-run -v agents/summarizer.md environments/cloud.yaml
```

Compare the fields in that output with the intent of the change, such as `allow_package_managers: true` for the environment above, before approving the merge.